# How to count the messages a Zoom Windows SDK app is processing

The Zoom Windows SDK delivers callbacks as Windows messages, so an app has to pull them off its queue and dispatch them. The Windows message loop guide in the Zoom plugin's meeting-sdk skill (anthropics/knowledge-work-plugins) supplies a small function for observing that activity.

**Step 1: Know the program's shape.** The guide's full example includes `<windows.h>`, `<zoom_sdk.h>` and `<auth_service_interface.h>` under `ZOOM_SDK_NAMESPACE`. Its `main()` sets `strWebDomain` on an `InitParam` to `L"https://zoom.us"`, calls `InitSDK(initParam)` and `CreateAuthService(&authService)`, authenticates while pumping messages, runs a main message loop, and ends with `CleanUPSDK()`. Messages are handled in two places: the authentication wait and the main loop.

**Step 2: Add the helper.**

```cpp
void ProcessMessagesWithDebug() {
    MSG msg;
    int messageCount = 0;
    while (PeekMessage(&msg, NULL, 0, 0, PM_REMOVE)) {
        messageCount++;
        TranslateMessage(&msg);
        DispatchMessage(&msg);
    }
    if (messageCount > 0) {
        std::cout << "Processed " << messageCount << " messages" << std::endl;
    }
}
```

Each call drains the queue and reports a total, staying quiet when the count is zero.

**Step 3: Keep a sleep in the surrounding loop.** The helper relies on `PeekMessage`, which does not block and returns immediately on an empty queue. The guide rates it as highly flexible but warns that it can spin the CPU, so the loop needs a pause such as `std::this_thread::sleep_for(std::chrono::milliseconds(100));`.

**Step 4: Match the symptom.** If no video frames arrive, the guide says to check the message loop in the main application loop. If callbacks are delayed, it says to ensure that message processing happens frequently enough.